**Q: Tear-sheet skill, S&P Global plugin: how is the Word file built, named and saved?**

Step 4 of the tear-sheet skill in anthropics/financial-services covers this. Claude first reads `/mnt/skills/public/docx/SKILL.md` for the mechanics of creating a docx file, which use docx-js via Node. The output filename follows a fixed pattern of company, audience and date:

```
[CompanyName]_TearSheet_[Audience]_[YYYYMMDD].docx
```

The skill's own example is `Nvidia_TearSheet_CorpDev_20260220.docx`, where the audience is Corp Dev (corporate development). The finished document is saved to `/mnt/user-data/outputs/` and presented to the user.